Three things are needed before PHP code can talk to Claude on Google Vertex AI: a region, a project ID and the `google/auth` Composer package. The package is installed once, and the other two values are passed by name when the client is built. After `use Anthropic\Vertex;`, the Anthropic PHP SDK call that takes them is the static method `Vertex\Client::fromEnvironment()`.

```bash
composer require google/auth
```

```php
use Anthropic\Vertex;

$client = Vertex\Client::fromEnvironment(region: 'global', projectId: 'my-project-id');
```